**Q: I was browsing the Zoom plugin in Anthropic's knowledge-work-plugins repo and saw something about GraphQL. What is that, and where does it live?**

The Zoom plugin is a partner-built plugin in Anthropic's knowledge-work-plugins GitHub repository, and its rest-api skill includes a reference titled "Zoom GraphQL API (Beta)", at `partner-built/zoom-plugin/skills/rest-api/references/graphql.md`. That reference presents the Zoom GraphQL API as an alternative to Zoom's REST API. Where REST works through fixed endpoints, the GraphQL API offers one endpoint for both querying Zoom data (reading it) and mutating it (changing it). The client names the data it wants, so it can request exactly what it needs and nothing more.